# Declared components and the three levels of `reach`

A plugin version can declare more than text for Claude to read. The Plugins API, offered only to Claude Enterprise organizations (not Claude Console organizations or those with HIPAA readiness enabled), condenses this into one field, `reach`, which says how far the version extends on members' machines and beyond.

The levels are decided in order. A version that declares an MCP server, a CLI, or something counted as one is `remote`, regardless of its other contents. A version that is not `remote` is `privileged` when it meets at least one privileged condition, or when the server could not exclude one. What remains is `contained`, typically skills, commands, and agents in files that meet no such condition.

Five kinds of declaration are privileged conditions:

- **Hooks** of every type, including one that posts to a URL.
- **Monitors**, background commands that keep running through a session. A `monitors/monitors.json` file qualifies.
- **LSP (Language Server Protocol) servers.** A `.lsp.json` file at the plugin's root qualifies.
- **Workflows**, scripts Claude Code can run. Any file in a root-level `workflows/` folder qualifies.
- **Settings** applied to the member's app.

Two further conditions concern Markdown content: pre-approved tools and shell-command syntax. All of these act wherever the member's session runs, which can be the member's own computer, and some can send data outward from there.

The `components` list is narrower than `reach`. It leaves out monitors, LSP servers, workflows, and app settings, so a plugin consisting only of a `workflows/` folder can show no components and still be `privileged`. An empty list is even compatible with `remote`.

The value also has an age. The server normally computes it at the moment the version is stored, using the rules in force then, so older versions can report less reach than they have. `reach` can also be `null`, which means unclassified.